Before joining her new employer, Sofia used Claude Code on her laptop with her claude.ai login. On her first day she runs `/login` and signs in to the company's Claude apps gateway through corporate SSO. She wants to know which identity her model requests now use.

In sessions signed in to a Claude apps gateway through `/login`, Claude Code authenticates model requests with the gateway token. It uses that token instead of Anthropic profiles or an earlier claude.ai login, because Claude Code uses one sign-in at a time. The upstream API key or cloud credential stays on the gateway.

Key-based credentials are a separate case. If the laptop's managed settings set `forceLoginMethod` and `forceLoginGatewayUrl`, a session that authenticates with `ANTHROPIC_API_KEY`, `ANTHROPIC_AUTH_TOKEN` or `apiKeyHelper` exits at startup.